`user.define_outcome` is the Claude Managed Agents event (beta, Claude API) that defines an outcome for the agent to work toward. The agent begins work on receipt. It is sent in the `events` array of `POST /v1/sessions/{session_id}/events`, and the response echoes it back with an `outcome_id` generated by the server. Subsequent `span.outcome_evaluation_*` events reference that `outcome_id`.